New to her job, a backend engineer has been asked whether her company's security ratings provider offers an operation for working with alerts, and what parameters it takes. The provider is Bitsight, and she does not yet know how its API is organized.

API discovery is one of the key capabilities of the Bitsight MCP server, which connects Claude to the full Bitsight API through the Bitsight plugin in the Claude marketplace. The server can list API groups, list and search operations, and read full OpenAPI schemas, the formal descriptions of the API.

She can work from broad to narrow in plain language: ask which API groups exist, ask for a list or search of operations related to alerts, then ask for the full schema. The server's tools include `list_api_groups`, `list_apis`, `search_apis`, and `read_api_schema`.